# Troubleshooting: events are missing from a Managed Agents thread listing on Amazon Bedrock

**Symptom.** Your application calls List Session Thread Events, the beta Claude Managed Agents endpoint on Amazon Bedrock that returns one thread's events, and some events you expected never show up.

**Cause 1: only the first page was read.** One response holds at most `limit` events. This optional int32 query parameter defaults to 1000, and 1000 is also its ceiling, so raising it cannot fit a longer thread into one response. Look for `next_page` in the response body. When it is present, more events remain; send its value as the `page` query parameter of the next request. Once there are no more results, the field is omitted, and its absence is the signal to stop.

**Cause 2: the cursor was altered or built by hand.** A `next_page` value matches the pattern `^page_[A-Za-z0-9_-]+$`, but it is opaque. Pass it back exactly as received, and do not treat it as a page number. Cursors are also forward-only, so they cannot step back to an earlier page.

**Cause 3: a type filter drops tool results.** The result of a built-in tool call may come as `user.tool_result` or as `agent.tool_result`. A filter that accepts just one of those can silently discard results. In Python, where `body` is the parsed JSON response, accept both:

```python
TOOL_RESULT_TYPES = {"user.tool_result", "agent.tool_result"}

results = [e for e in body["data"] if e["type"] in TOOL_RESULT_TYPES]
cursor = body.get("next_page")  # None when the field is omitted
```